**Testing for the service logon problem before or after rollout**

An administrator can learn whether Windows policy blocks Claude Desktop's virtual machine either on a device already showing the problem or, ahead of rollout, on one covered by the policy. The device must have Virtual Machine Platform enabled, and the test runs as an administrator. Trouble shows as "SeServiceLogonRight not granted to S-1-5-83-0" or "SeDenyServiceLogonRight is set for S-1-5-83-0", where `S-1-5-83-0` is the SID of `NT VIRTUAL MACHINE\Virtual Machines`. The tool is the readiness check, and these texts appear on its **VM service logon right** line.